**Running Claude models by way of an Amazon service**

A developer who wants to use Anthropic's Claude models through an Amazon offering should look for Amazon Bedrock. Suppose an engineer is asked to find out whether Claude can be reached on the Amazon side at all. The service to name in the reply is Bedrock, since Claude models run through it. Follow-up questions, for example whom to contact for customer support when using Claude this way, are addressed in the Claude Help Center articles grouped under Amazon Bedrock.